Professor Lindqvist runs both an immigration clinic and a consumer clinic. He wants the AI drafting help to do more of the writing in one than in the other, and he asks where that is controlled.

The draft skill of the legal-clinic plugin, in Anthropic's claude-for-legal repository, runs a pedagogy check for this. It tells Claude to read the supervisor guide for the practice area:

```
~/.claude/plugins/config/claude-for-legal/legal-clinic/guides/<practice-area>.md
```

Claude checks that guide's `pedagogy_posture` setting, which can be `guide`, `assist` or `teach`. Under `assist` Claude produces the work product, under `guide` it produces the structure and checklist, and under `teach` it leaves the drafting to the student. Because the path is per practice area, each clinic's guide can carry its own setting. If no guide exists, or a guide exists without a posture, the skill uses `guide`.